The Federation endpoints of the Claude API share one authentication requirement: each call needs an OAuth access token that carries the `org:admin` scope. The rule holds for every path under `/v1/organizations/federation_issuers` and every path under `/v1/organizations/federation_rules`, for the read operations (list and get) as much as for the ones that create, update, archive, add or remove. Admin API keys are not accepted on any of these endpoints.